A 400 `invalid_request_error` after a move from Claude Fable 5.1 to Claude Fable 5.2 may trace back to a tool definition. One cause is an advisor that is neither Claude Fable 5.2 nor Claude Mythos 5.2 paired with a Claude Fable 5.2 executor in the beta advisor tool; the advisor's `model` must be `claude-fable-5-2` or `claude-mythos-5-2`. Another cause, on any platform other than Amazon Bedrock, is a request that still declares the earlier computer use tool, `computer_20251124`.